Zoom's OAuth endpoints are listed as a sanity check in the `build-zoom-team-chat-app` skill of the partner-built Zoom plugin, in Anthropic's knowledge-work-plugins repository. The authorize URL is `https://zoom.us/oauth/authorize`, and the token URL is `https://zoom.us/oauth/token`. The skill adds a troubleshooting note: if `/oauth/token` returns a 404 or HTML, use `https://zoom.us/oauth/token`.